**Q: I'm building a web front end with Claude Code, and I'm worn out from opening the browser, checking the page, and describing what I see. Any way to cut down on that?**

Yes: install the Claude in Chrome extension, which is listed in the Chrome Web Store. With it, Claude Code can control a browser tab and test your UI directly. This is one case of a broader tip for the coding phase. When you give Claude Code tools that help it complete its goals, a lot of the back and forth between you and Claude goes away. For web UIs, the extension is the tool that fills that role.